Multiplying final-year EBITDA by the current median multiple at which peers trade (12-15x EBITDA is the example range) yields a terminal value in Anthropic's initiating-coverage skill. In its illustration, $800M of 2029 EBITDA at 13x gives $10,400M. Between this approach and perpetuity growth, the instruction is "Choose one method or average both." Task 3 of the skill, in the equity-research plugin of the anthropics/financial-services repository, lists it as Method 2: Exit Multiple, the alternative to the preferred perpetuity growth method.